**Review comments on a cost-migration plan**

The plan under review covers an eval-driven migration of a Claude-powered app to a cheaper configuration of model, prompt and effort. Three passages need changes.

> "We ran the mechanical prompt audit before the model × effort grid, so low-effort cells that failed are truly dead."

The evidence does not support this. The recorded rescue of a failing cheaper cell followed a round-3 cleanup driven by transcripts. Nobody has tested whether the lighter Step 1 audit recovers such cells by itself. The nearest evidence is an earlier program whose audited cells far outscored cells that only swapped the model, on the same eval, and that is merely suggestive. Keep the one-cell re-probe after prompt tuning.

> "We will report the best score from the prompt-tuning rounds."

Report the joint confirm instead. After prompt tuning, and after the re-probe if it promoted a cheaper cell, sample effort again around the chosen point with n>=3. That run serves as the pre-registered test of model, prompt and effort together, and its result is the headline figure.

> "Success criteria will be agreed once results are in."

Register them before the confirm fires. There are three adoption gates. The quality band requires the held-out score to stay within a stated distance of the incumbent configuration. The cost margin requires the candidate to be strictly cheaper beyond a registered margin. The mechanism gate requires the predicted cause of the saving to be visible in the measurements. If held-out cases exist, run the confirm on them.